**`--output-format` and `output_write_failed` in MCP Inspector load tests**

`--output-format` cannot be used in an MCP Inspector CLI load test: the flag is refused when `--load` is present. The per-call file that `--output <path>` requests in a `--load` run is written as NDJSON, one line per measured call. `output_write_failed` is the error for an `--output` file that can't be written. The CLI prints the load-test summary first and then exits with code `1`.